**How to run a prior-work check with Lacuna Research**

A prior-work check asks whether an idea has already been studied. It is one of the three jobs that Lacuna, a knowledge graph of machine learning and AI research, is meant for; the other two are literature review and related work. With the Lacuna Research connector added to Claude, a check can proceed in four steps.

1. **Search broadly.** Describe the idea and ask Claude to search for it. The connector's search covers papers, authors, venues, institutions and research directions, so the first query need not be limited to papers.

2. **Pull in papers you already know.** If you have a reference in hand, give Claude its identifier. Lacuna Research supports looking up a paper by arXiv ID, by DOI or by OpenReview link.

3. **Read the closest matches.** For a given paper, Claude can read the summary, the figures and the full text. It can also read the related papers, which offers a way to move outward from one close match to others.

4. **Look for artifacts.** Ask whether the papers have anything linked to them. Claude can find code repositories, datasets and models linked to papers, on GitHub, Hugging Face and Zenodo.

The order above is one reasonable sequence, and someone who starts from a single known paper could begin at the second step.